A home-inspection app sends photos to Claude, and its lead developer assumes that whatever wipes old files from the company's bucket must be able to open them too. The opposite holds for a customer-held Amazon S3 bucket under Claude Platform's Enterprise Frontier Safeguards (EFS). Anthropic's media purge runs through `anthropic-efs-${RoleDigest}-media-erasure`, assumed with the source identity (purpose label) `anthropic-efs-purge`, and its policy `anthropic-media-erasure` contains exactly two statements:

1. `ListMediaVersions` allows `s3:ListBucketVersions` when the prefix is `media/*` or `safeguards-data/media/*`.
2. `HardDeleteMediaVersions` allows `s3:DeleteObjectVersion` on those same two folders.

That is enough to find versions and delete them permanently. The policy has no `s3:GetObject`, no `s3:PutObject` and no statement on the bucket's KMS key, so the role can neither read nor write an object. Nothing under `slab/` or `slab-manifest/` is within its reach.